**Q: Does the Claude Desktop MDM profile have to go completely once we're on the admin console? A lot of our devices can't reach anything without a network proxy.**

Not completely. Migrating Claude Desktop to the Enterprise Admin Console normally means removing the configuration profile or registry policy, but you may keep a profile whose contents are limited to app-behavior keys and `forceLoginOrgUUID`.

Your proxy case is covered too: on devices that need a network proxy, keep the network proxy keys. For the keys you do remove, such as bootstrap keys, delete them fully and don't leave them in place with empty values.